**What SEP-2133 established**

SEP-2133, the Model Context Protocol (MCP) proposal created on 2025-01-21, set up a lightweight framework for extending MCP through extensions that are optional and composable. It defined a governance model and a presentation structure for them. The aim was to let the MCP ecosystem evolve and try new capabilities while the core protocol remained stable, with no obligation on every implementation to adopt a given extension. SEP-2133 is Final and kept as a historical record; the current MCP specification governs today's requirements.